**Where does the setup file for EFS customer-owned storage come from?**

*I look after our AWS account and was told to grab "the setup file" for our Enterprise Frontier Safeguards S3 bucket. Where is it, and can anyone on the team download it?*

The file comes from the **Connect storage** dialog in the Claude Console. That same dialog also runs the test of your setup. An Organization Admin in the Claude Console is the person who gets the setup file and connects the bucket, so line one up before you start if you don't hold that role yourself. This applies to customer-owned storage in Enterprise Frontier Safeguards (beta), the feature that keeps a workspace's Sealed Safety Data in a bucket in your own cloud account.